Priya, a platform engineer at a logistics company, has inherited an observability setup from a colleague and wants to see which workspaces are attached to the place where the organization's telemetry is sent. In the Claude API, that place is a telemetry destination, an OpenTelemetry destination registered for the organization, and each destination has a workspace list.

The Organization endpoint that answers her question is List Telemetry Destination Workspaces. She sends a GET request with the destination's ID in the path:

```
GET /v1/organizations/telemetry_destinations/{destination_id}/workspaces
```

The response lists the workspaces on that destination's workspace list, ordered with the newest entry first. The workspaces added most recently therefore appear at the top, which is where Priya looks to see the latest additions her colleague made.